**Why an EFS webhook body can't update a customer record by itself**

Copying a customer's new status straight out of a webhook body is impossible with Enterprise Frontier Safeguards (EFS) on Claude Platform, because the body has no status in it. What arrives is an identifier for the affected customer's user profile. A second step supplies the status: retrieve that profile with `GET /v1/user_profiles/{id}` and read `programs.efs` (C# and Go: `Programs.Efs`). The identifier to put in the path comes from `data.user_profile_id`, a field of the `user_profile.program_status_updated` event that Anthropic sends when a customer's EFS status might have changed.